**Briefing: the Clawifi plugin**

Clawifi is a plugin in the Claude marketplace, with its listing at https://claude.com/marketplace/plugins/clawifi. The company named as its maker is ReARC Labs Inc., and the listing carries the label "Anthropic verified". Two organizations therefore appear on the entry in different roles: ReARC Labs Inc. is credited with making the plugin, while Anthropic's name appears in the verification label.

The listing sums up the plugin in a single sentence: "Agent-native internet gateway: search, fetch, scrape, crawl, map and extract web content through the hosted Clawifi API."

That sentence has three parts. First comes a category, since Clawifi is presented as an "agent-native internet gateway". Next comes a set of six operations, all applied to web content:

1. search
2. fetch
3. scrape
4. crawl
5. map
6. extract

Last comes the route by which those operations run, which is the Clawifi API, described as hosted. The name Clawifi thus covers both the plugin in the Claude marketplace and the API that the plugin works through.